Will a nightly job hang waiting for keystrokes? A developer on a laundromat-chain help desk worries about this, because `ant beta:agents list` opens a browsable screen when she runs it by hand. In the `ant` CLI, the default output depends on the kind of command and on where the output goes.

List and retrieve commands open the interactive explorer, a terminal interface for browsing responses, when they write to a terminal. Piped, the same commands print indented JSON, so a job that pipes its output gets plain data. Commands that create or modify resources use the `auto` format by default, which is indented JSON as well.

An explicit `--format` overrides either default, and adding it makes her job's output independent of where it goes:

```bash
ant beta:agents list --format json
```